A support manager, Dede, is about to call a long-time subscriber who has raised a complaint. She wants background on that person first and asks a teammate whether Claude has any way to look up people and their activity in the company's analytics.

Her teammate points to the Baremetrics plugin for Claude, since the company tracks its SaaS analytics in Baremetrics. Among the plugin's tools, which are the named actions it makes available to Claude, three deal with customers: `list_customers`, `get_customer`, and `list_customer_events`. The plugin also includes `list_events` for events.

Customers and events are both among the data areas named on the plugin's Claude marketplace listing, and the access is read-only. Dede can therefore add the Baremetrics plugin with the listing's "Add to Claude" button, and Claude can read customer and event data without modifying it.